A hospital supplier's operations team keeps its Slack configuration in a repository. On Monday a job set Claude to answer only when mentioned in the procurement channel. By Thursday Claude is replying unprompted, and the job's history shows no later write.

A person most likely changed it. In the Claude Tag API, which is in beta for Claude Enterprise organizations only, `reply_mode` is the setting for how Claude takes part in a channel, and the API isn't its only writer. When someone chooses a mode in Slack or in claude.ai, that choice replaces the stored one. This holds even in Claude Tag read-only mode, so that mode doesn't lock the value.

The team's job should read the channel again to see the current mode. If it needs the earlier behavior back, it can store `{"type": "mention_only"}` again through Update Slack Channel.